To confirm that a $436m deal on $45m of revenue was priced at a 9.7x revenue multiple, divide the deal value by the revenue:

```
Verify: 436 ÷ 45 = 9.69 ≈ 9.7x ✓
```

Enterprise value (EV) always goes on top of the division, whether the metric below is revenue or EBITDA (earnings before interest, taxes, depreciation and amortization), and reversing the two is an error to check for. Multiplying the metric by the multiple gives the implied EV. These definitions of EV/Revenue and EV/EBITDA come from the Pitch Agent plugin's pitch-deck skill in anthropics/financial-services, in the file `calculation-standards.md`.